**Where does "Custom Opus model" come from in Claude Code's model picker?**

*New to Claude Code. A colleague's config pins our Opus model, and `/model` describes it as "Custom Opus model…". Can we write something more useful?*

That text is the default description for a pinned model, meaning one whose ID was fixed with an environment variable such as `ANTHROPIC_DEFAULT_OPUS_MODEL`. If no description is set, the row in the `/model` picker shows one that begins `Custom Opus model`, `Custom Sonnet model` or `Custom Haiku model`, depending on the row.

To replace it, set the matching variable: `ANTHROPIC_DEFAULT_OPUS_MODEL_DESCRIPTION`, `ANTHROPIC_DEFAULT_SONNET_MODEL_DESCRIPTION` or `ANTHROPIC_DEFAULT_HAIKU_MODEL_DESCRIPTION`. For your Opus row:

```bash
export ANTHROPIC_DEFAULT_OPUS_MODEL_DESCRIPTION="Our pick for planning work"
claude
```

A shell `export` lasts for that terminal session. Put the variable under `env` in `settings.json` to apply it every time `claude` runs.